**Questions and answers about the Bria AI plugin listing**

*Does the Claude marketplace include Bria AI?*
Yes. The marketplace on claude.com lists Bria AI as a plugin.

*How is the Bria AI plugin marked?*
The words "Anthropic verified" appear on its marketplace page, next to the plugin's name.

*Where can someone find the page?*
The address is https://claude.com/marketplace/plugins/bria-ai, where `bria-ai` is the final part of the path.

*What else does the Bria AI page show?*
After the "Anthropic verified" mark, it shows an item labeled "Plugin source" followed by "View source".